# Troubleshooting the Blackbaud connector in Claude

The Blackbaud connector gives Claude secure access to Raiser's Edge NXT fundraising data, so that users can look up donor profiles, review gift history, search events and draft personalized communications in natural language. The checks below compare a setup against the steps for each role.

## The connector does not show "Connected"

For an individual user, Blackbaud shows as "Connected" when setup is complete, so retrace the steps. Confirm that you logged in to Claude with your enterprise account. Open the connectors directory, search for Blackbaud, open its page and connect it to Claude. The connection also involves signing in with your Blackbaud ID and granting permissions, so check that you did both.

## You are unsure whether the team-level setup was done

Ask the organization owner in Claude. The owner opens the connectors directory, searches for Blackbaud, opens its page and selects "Connect for your team" or "Add for your team". Any prompts that follow have to be completed to finish.

## You are unsure whether the Blackbaud side was set up

Ask your Blackbaud marketplace admin. The admin goes to the Claude for Blackbaud app in the Blackbaud Marketplace, connects it to the Blackbaud environment and approves scopes for constituent and event data access. Constituent data means the donor records in Raiser's Edge NXT.

## Claude does not return data you expected

Check what your own Blackbaud account is authorized to access. Claude only accesses data that the user's Blackbaud account authorizes, so data outside that authorization is out of Claude's reach.